**`'requesting'` status in `SDKStatus`**

`'requesting'` joined the `SDKStatus` type in version 0.2.108 of the Claude Agent SDK for TypeScript. It marks the moment before an API request. The condition is that `includePartialMessages` is enabled; in that case the stream emits the following message ahead of each API request:

```ts
{type:'system', subtype:'status', status:'requesting'}
```